Naming the read-only tree for the Code Modernization plugin's early-access pane is the job of `legacyDir`, whose value is `legacy` unless changed. How the pane spells the plugin's commands comes from `commandPrefix`, which starts out as `/code-modernization:modernize-`. Whether reads of legacy code carry context from the analysis depends on `xray`, enabled by default. All three, together with `system`, `track` and `panel`, can be changed in two places: `/config`, or the `pluginConfigs` part of settings.